Keeping rules for retiring individual features next to a release versioning scheme is established practice outside the Model Context Protocol (MCP). Kubernetes does it with its deprecation policy and Node.js with its deprecation cycle. IETF practice shows the same pattern: RFC 8996 deprecates TLS 1.0 and 1.1 inside the TLS protocol family. These are the three examples cited to justify MCP's own feature states (Active, Deprecated, Removed) in SEP-2596, the Specification Feature Lifecycle and Deprecation Policy created on 2026-04-17.